**`platform_spend_limit_created`**

`platform_spend_limit_created` is the Claude Compliance API activity, listed by `GET /v1/compliance/activities`, for the creation of an org-level fixed-dollar spend limit. Its `limit_action` field gives the action taken when the limit is reached: `notify_only` or `notify_and_pause`. Its `limit_usd` field is the spend limit threshold, and despite the name the number is in USD cents, not dollars. Both fields are optional and may be null.